An installer or setup UI that stays reachable once installation is finished, or multi-tenant signup and activation paths present on a single-tenant install, is code for a mode the install is not in. The Claude Security plugin calls this wrong-mode code. Alongside it, Claude is told to check for older client protocols enabled at shipping yet used by no default workflow, and for experimental or complex code reachable with no explicit enablement, above all cryptographic parsing and verification of material an attacker supplies. These patterns guide the candidate search in the plugin's Default Attack Surface Reduction stage.